Pearson Professional Assessments delivers the exams of Anthropic's Claude Certification Program. Every exam is proctored, which means it is taken under supervision, and test takers must validate their identity before they begin. A person who passes receives a digital badge through Credly by Pearson. Anthropic says it works with Pearson to draw on its global assessment and credentialing infrastructure.